Signature verification of incoming webhooks is one practice that every analyzed Zoom Team Chat sample chatbot has in common. That finding comes from the samples reference inside the partner-built Zoom plugin for Claude (anthropics/knowledge-work-plugins on GitHub), which examined ten official Zoom sample applications. To perform the check, a bot needs the signature and the request timestamp, and it takes them from two headers named `x-zm-signature` and `x-zm-request-timestamp`.

```javascript
req.headers['x-zm-signature']
req.headers['x-zm-request-timestamp']
```